An American publisher hires a Canadian illustrator for a children's book series. The editor, Rosalind, assumes that once the rights are signed over the publisher can do as it likes, and she asks legal whether the artist could retain any personal claim over credit or changes to the work.

The topic is moral rights, which the `/ip-clause-review` skill in Anthropic's claude-for-legal repository (ip-legal plugin) tells Claude to flag in its jurisdiction note. According to the skill, EU member states, Canada and much of the civil-law world recognize moral rights (paternity and integrity) that may not be fully assignable or waivable. US recognition is narrow: VARA, for visual art.

Since the illustrator is in a moral-rights jurisdiction, the skill says a waiver or non-assertion covenant matters, and it rates a missing waiver in such a jurisdiction as 🟠 High. An attorney reviews the finding.